**Q: How long can a Message Batch keep running, and where do I see the deadline?**

The limit is 24 hours from creation. When you create a batch with the Claude API's Message Batches API, the returned `MessageBatch` object includes two relevant timestamps. `created_at` is the time at which the batch was created. `expires_at` is the time at which the batch will expire and end processing, which is 24 hours after creation.

Both fields are RFC 3339 datetime strings, formatted like `2024-08-20T18:37:24.100435Z`. A batch begins processing immediately once created and can take up to 24 hours to complete. You don't have to compute the cutoff yourself, since `expires_at` gives it directly.